Two buttons in a tax-season study app for accounting students share one client with a 90-second limit. "Quick answer" waits for the complete reply and sometimes fails. "Walk me through it" streams for four minutes without complaint. The developer suspects a bug.

Both outcomes match how `timeout` works in the Anthropic TypeScript SDK. Without streaming, the Claude API sends response headers only after the response is finished, so the limit spans everything Claude spends writing, and reading the response body counts too. With streaming, the clock covers just the wait for headers, and a stream that is flowing is never cut off by it. File downloads follow the streaming rule.

To stop a stream in progress, the app has to cancel it, for example by calling `abort()` on a `client.messages.stream()` stream. Prolonged silence on a started stream is handled by a separate option, `streamIdleTimeout`.